**Web campaign service and campaign metadata**

The web campaign service and campaign metadata are the two means by which the Zoom Contact Center SDK for Android supports campaigns. The `contact-center/android` skill in the partner-built Zoom plugin, part of Anthropic's anthropics/knowledge-work-plugins repository, lists this campaign support in its summary of the SDK surface, alongside the SDK manager `ZoomCCInterface` and the channel services.